Because the wrong steps can cut a tunnel off, a Claude Enterprise administrator with a research preview MCP tunnel does some checking before replacing or upgrading anything. The tunnel stays operational in claude.ai during that time. Four items are on the list: the organization's access to MCP tunnels, any Tunnels API key from the original install, the IP allowlist entry that connect tokens require, and the presence of a Beta token. Together they make up the checks for upgrading from the research preview.